# How a connector review request can be stopped or canceled

Sign-up from your connector is part of signing in with Claude, which is a Beta Service: endpoints, parameters, and behavior can change during the beta. With this feature, a dialog box in Claude offers **Continue with Claude** to people who add your connector. The dialog box stays off for your listing until you ask Anthropic to turn it on. The Claude Console is where you find the connector and request its review. The app in this discussion is the OAuth app that your live server uses.

Two cases stop or cancel a connector review request. The first concerns the OAuth app, and the second concerns the Console organization.

In the first case, someone makes a change to the app, and that change starts a review of the app. A connector review request that is open at that moment is canceled. Each connector in the request returns to one of two statuses, **Test link only** or **Not approved**. The remedy is to wait for the app's review to end and then request the connector review again.

In the second case, the organization has a data setting such as zero data retention, HIPAA readiness, or a customer-managed encryption key. These three are examples of such settings. An organization with one of them can't submit connectors in the Console, and it contacts Anthropic support instead.

The two cases differ in what they affect. An app change cancels a request that was already submitted, while a data setting blocks submitting through the Console in the first place.